**Briefing: the Impact Assessment Document**

**What it is.** The Optimization Function Selection skill, part of the scientific-problem-selection skill in Anthropic's bio-research plugin, helps scientists define how a project should be evaluated. It instructs Claude to produce a 2-page Impact Assessment Document as the deliverable. The first page is titled Framework and Scoring, and the second is titled Communication and Alignment.

**How page 1 opens.** The project is assigned one of four types: Basic Science, Technology Development, Invention or Custom. A rationale explains why that type fits. The page then sets out the optimization function, meaning the pair of metrics used to judge the project, by giving the X-axis metric and the Y-axis metric a name and a definition each. When a custom metric is used, the page also explains why standard metrics don't fit.

**What page 2 covers.** Value system alignment records what drives the user, their definition of success, whose approval matters, and how the project fits their values. A list of potential mismatches follows, and each entry has a scenario in which it might happen and a way to prevent it. A communication strategy then addresses talks, papers, grants and mentors.

**How it closes.** A comparative table has four rows: the user's project, two benchmarks and one alternative. Each row shows the type, the X-score and the Y-score, along with notes. Three action items come last:

1. A specific step to strengthen the X-axis score or argument.
2. A specific step to strengthen the Y-axis score or argument.
3. Communication alignment with key stakeholders.